Pressed by a product team eager to sign, a lawyer at a robotics startup has to explain which open contract points would stop the deal outright and which are merely preferences.

The Negotiation Priority Framework in the `/review-contract` skill names the first group Tier 1, Must-Haves (Deal Breakers). The skill is part of the Legal plugin in Anthropic's knowledge-work-plugins repository, and the framework sorts proposed contract changes into three tiers by negotiation priority. Tier 1 holds issues the organization cannot proceed without resolving:

- Uncapped or materially insufficient liability protections.
- Missing data protection requirements for regulated data.
- IP (intellectual property) provisions that could jeopardize core assets.
- Terms that conflict with regulatory obligations.

The skill's strategy is to lead with Tier 1 items and never concede on them without escalation. Its analysis is not legal advice and should be reviewed by qualified legal professionals.